The lead engineer at a furniture retailer has a list of jobs for the company's website, whose content is kept in Sanity. Some product entries must be found and others written, one query runs slowly, a new content type needs a structure, and the editors have asked for Visual Editing. He wonders whether one tool for Claude covers all of it.

According to its listing in the Claude plugin marketplace, the Sanity plugin serves four purposes that match his list. It is used to query and author content, which covers the product entries. It builds and optimizes GROQ queries, which addresses the slow one. It designs schemas, which suits the new content type. It also sets up Visual Editing.

The plugin, an integration with the Sanity content platform that includes an MCP server, agent skills and slash commands, is listed at https://claude.com/marketplace/plugins/sanity.